**Semantic versioning means minor bumps never break anything, right? I was going to let our bot auto-merge every minor update of the `anthropic` Rust crate.**

Hold off on that until version 1.0. The Anthropic Rust SDK does follow semantic versioning (SemVer), in the form that Cargo defines it at https://doc.rust-lang.org/cargo/reference/semver.html. The SDK is also in beta, and minor releases before version 1.0 can include breaking changes. A minor update of the crate can therefore require edits to your code, so build and test each one before you merge it. The crate's version is also distinct from the Claude API version that the SDK sends with requests, which is a date such as `2026-10-21`.